**How to Read and Use a Deadline Block from the Legal-Clinic Intake Skill**

A law student running `/legal-clinic:client-intake`, part of Anthropic's claude-for-legal legal-clinic plugin, receives each deadline as a fenced code block meant for the plugin's deadlines skill. The fields arrive pre-populated from the intake in this shape:

```
/legal-clinic:deadlines --add
  case=[case slug or client-last-name-keyword]
  type=[response|hearing|statute-of-limitations|discovery|cure-period|filing-window|notice|other]
  description="[one-line description of what is due]"
  due=[VERIFY — student + supervisor compute from triggering event]
  source="[triggering event + statute/rule cite, e.g., 'UD complaint served 2026-05-04, CCP § 1167']"
  owner=[student name]
  warnings=[14,7,3,1]
```

1. **Check the identifying fields.** `case` holds a case slug or a keyword from the client's last name, `description` says in one line what is due, `owner` names the student, and `warnings` is set to `[14,7,3,1]`. The `source` field pairs the triggering event with a statute or rule citation.
2. **Confirm the category.** `type` takes exactly one of eight values: response, hearing, statute-of-limitations, discovery, cure-period, filing-window, notice, or other.
3. **Look at `due=`.** A real date appears there only when the triggering document itself gives one, as with a hearing date on a summons, an ICE check-in date, or a protective order's renewal deadline. A date that must be counted from an event, or a jurisdictional deadline such as a response deadline, a statute of limitations, or a notice window under a specific rule, keeps the marker `[VERIFY — student + supervisor compute]`.
4. **Do the math with your supervisor.** The deadlines skill will not calculate the date, so you and your supervisor compute it and update the entry.
5. **Copy each block separately.** The intake skill writes one block per deadline and never merges them, because each passes through the deadlines skill's duplicate check before it is added.